The computer use toolset and the browser use toolset can be called with Claude on Amazon Bedrock's `bedrock-runtime` endpoint, through the InvokeModel API. Only select models offer them there, and the two toolsets share one list of supported models, so a model that accepts one also accepts the other. A request turns a toolset on through its `tools` array. An entry of type `computer_toolset_20260801` adds computer use, and an entry of type `browser_toolset_20260801` adds browser use.